An agent that has just received a tool call from Claude cannot ask for a conversation summary at that moment. While the final `assistant` turn closes on a tool call with no results yet sent, the Claude API refuses the summarization request. The order that works is tool results for that turn first, summary request afterward. This ordering rule applies to on-demand compaction, requested through the `compaction` parameter under the `compact-2026-09-04` beta header.